# Incident Write-Up: Claude Code Sign-In Stopped for a Whole Organization

**Summary.** In this example, an admin tidying a Claude Platform organization archived a workspace named Claude Code because nobody remembered creating it. Engineers across the organization then could not sign in to Claude Code through Console billing.

**Cause.** Archiving the Claude Code workspace disables Claude Code sign-in through Console billing for the entire organization.

**Why nobody recalled creating it.** Anthropic creates this workspace automatically the first time a member signs in to Claude Code with a Claude Console account, and adds that member to it. Each member who signs in afterward is added in the same way. The workspace exists to keep Claude Code traffic apart from the organization's other API workloads.

**Why its keys looked unfamiliar.** The admin saw many API keys that no one had made by hand. Claude Code mints one key per user in this workspace at sign-in, and the Console does not allow manual key creation there. These keys differ from workspace keys in one respect: a Claude Code key stops working once its owner is removed from the workspace or from the organization.

**What the admin wanted.** The goal was to restrain usage, and targeted controls exist for that:

| Goal | Control |
| --- | --- |
| Bound Claude Code's draw on capacity | Claude Code usage is rate-limited separately; cap its share of the organization's limits under Rate limits in the Claude Console (`platform.claude.com/spending/rate-limits`) |
| Bound one person's cost | Set a per-user monthly spend limit, which only the Claude Code workspace supports |
| Stop one person's Claude Code key | Remove the key's owner from the workspace or organization |

**Follow-up.** The cleanup checklist now lists the Claude Code workspace as one to leave unarchived.